**What's the reliable way to make Claude Fable 5.2 think less: wording in the prompt or some API setting?**

Use the setting. The effort parameter controls how deeply Claude Fable 5.2 thinks, and it defaults to `high`, so choose a lower level when you want less thinking.

Prompt wording is the habit to drop. Claude Fable 5.1 usually obeys an instruction like "answer directly without deliberating." In Anthropic's testing, that kind of line didn't stop Claude Fable 5.2 from thinking at `medium` effort and above. Delete such lines from any prompt you carry over.

Switching thinking off isn't an option either. Adaptive thinking, where the model decides when and how much to think, is always on for Claude Fable 5.2, and `thinking: {type: "disabled"}` returns a 400 error.